A request on Google Cloud that sends `server-side-fallback-2026-07-01` or `server-side-fallback-2026-06-01` meets the beta header requirement for credited refusal retries on one offering: Claude Models on Google Cloud (Anthropic managed). The Google managed offering lists neither of them, so an application that moves there has to send `fallback-credit-2026-07-01` or `fallback-credit-2026-06-01`. That pair is valid on the Anthropic managed side as well. The Messages API beta behind these cheaper retries on another model is fallback credit.